# How to give a slow MCP tool more time on self-hosted Claude Managed Agents (Docker Compose)

Suppose an MCP tool that builds a report needs about seven minutes. A self-hosted Claude Managed Agents server gives up an MCP tool call after four minutes by default, so the call is abandoned before it finishes.

**1. Pick the right timeout.** Four timeouts sit under `limits`, and only one of them concerns MCP tools.

- `limits.mcp_call_timeout` (`CMA_LIMITS__MCP_CALL_TIMEOUT`, `4m`) bounds one MCP tool call. This is the one to raise.
- `limits.model_call_timeout` (`CMA_LIMITS__MODEL_CALL_TIMEOUT`, `20m`) bounds one model call, retries included, after which the server cancels it.
- `limits.stream_idle_timeout` (`CMA_LIMITS__STREAM_IDLE_TIMEOUT`, `5m`) makes the server give up one attempt at a model call whose response has delivered nothing for that long.
- `limits.event_stream_idle_timeout` (`CMA_LIMITS__EVENT_STREAM_IDLE_TIMEOUT`, `10m`) closes a client's event stream that has gone that long without an event.

**2. Edit the settings file.** In `compose.config.yaml`, beside `docker-compose.yml`, set `limits.mcp_call_timeout` to a value above the tool's run time, such as `8m`.

**3. Consider connected clients.** If a client's event stream might see no event for more than 10 minutes, raise `limits.event_stream_idle_timeout` too. Its value must be greater than zero. The similarly named `limits.stream_idle_timeout` is the wrong setting for this, since it watches the model's response and not the client's stream.

**4. Restart and verify.** From the directory that holds the file, run:

```bash
docker compose restart cma-server
docker compose ps cma-server
```

Confirm that the second command shows `healthy`. The restart succeeds even when the server can't start.